An author of Claude Code plugin skills who wants the complete skill-creator methodology can find it inside the plugin-dev plugin. Its skill-development skill, which gives guidance on creating effective skills, keeps the full original skill-creator content in a separate bundled file and points to it from its main SKILL.md. That file's path, relative to the skill-development directory, is `references/skill-creator-original.md`.